**Q: There seem to be a lot of live transcription events in the Zoom Video SDK for Linux and I keep mixing them up. How many are there, and what does each one give me?**

`IZoomVideoSDKDelegate`, the SDK's event callback interface, has five, according to the Linux API reference in the partner-built Zoom plugin. `onLiveTranscriptionStatus` passes a status value. `onLiveTranscriptionMsgReceived` passes the message text as `const zchar_t* ltMsg`, the user and a `ZoomVideoSDKLiveTranscriptionOperationType`. Both `onLiveTranscriptionMsgInfoReceived` and `onOriginalLanguageMsgReceived` take a single `ILiveTranscriptionMessageInfo*`. For errors, `onLiveTranscriptionMsgError` supplies the spoken language and the transcript language, each as an `ILiveTranscriptionLanguage*`.

```cpp
virtual void onLiveTranscriptionStatus(ZoomVideoSDKLiveTranscriptionStatus status) = 0;
virtual void onLiveTranscriptionMsgReceived(const zchar_t* ltMsg,
                                           IZoomVideoSDKUser* pUser,
                                           ZoomVideoSDKLiveTranscriptionOperationType type) = 0;
virtual void onLiveTranscriptionMsgInfoReceived(ILiveTranscriptionMessageInfo* messageInfo) = 0;
virtual void onLiveTranscriptionMsgError(ILiveTranscriptionLanguage* spokenLanguage,
                                        ILiveTranscriptionLanguage* transcriptLanguage) = 0;
virtual void onOriginalLanguageMsgReceived(ILiveTranscriptionMessageInfo* messageInfo) = 0;
```